Claude Code 2.1.293 adjusted two kinds of fetching. For Team and Enterprise organizations, startup was improved: policy and managed settings are fetched earlier, and a request that stalls is retried after 3 seconds. Separately, claude.ai skill syncing was changed so that, while no session is in use, it checks for changes about every 40 minutes instead of every 10.